**I'm fairly new to Anthropic's Compliance API and I'm reading about chat messages. There's an object called `MessageListResponse`, and from the name I figured it holds the entire list of messages in a conversation. Have I got that right?**

No, although the name does suggest it. In the Compliance API's chat messages documentation, `MessageListResponse` is described as "A single message in a chat conversation." Treat one such object as one message. It is documented alongside the "Get chat messages" endpoint, `GET /v1/compliance/apps/chats/{claude_chat_id}/messages`, which retrieves message history and file metadata for a specific chat. Fields on that single message include `content`, `files`, `generated_files` and `artifacts`.